# `policyHelper` and the merge opt-in

`policyHelper` can supply Claude Code's managed settings for a fleet, and when it does, the `parentSettingsBehavior: "merge"` opt-in is unavailable to that fleet. Parent settings are what an app such as Claude Desktop passes when it starts Claude Code, and Claude Code does not merge them on `policyHelper` fleets. The limit is relevant to Claude apps gateway deployments, where machines that only run Claude Desktop otherwise need this opt-in.